Twenty tools, falling into groups of seven, seven and six by name, make up one Claude Marketplace listing's tool set. Seven begin with `person_`: `person_add`, `person_change`, `person_count`, `person_find`, `person_find_steps`, `person_tags` and `person_views`. Another seven begin with `project_`: `project_add`, `project_change`, `project_count`, `project_find`, `project_find_steps`, `project_tags` and `project_views`. The last six are `about_me`, `add_note`, `add_todo`, `full_content`, `save_draft` and `timeline`. All 20 belong to the Cloze MCP Server.